# Spot the Errors: A Draft Setup for Claude Managed Agents

Below is a draft for the Claude Managed Agents beta in the Python SDK. The job analyses `data.csv` overnight with an MCP server's tools plus the built-in tools, and has no need for the web.

```python
agent = client.beta.agents.create(
    name="MCP Agent",
    model="claude-opus-5-6",
    mcp_servers=[
        {"type": "url", "name": "my-tools", "url": "https://my-mcp-server.example.com/sse"},
    ],
    tools=[{"type": "mcp_toolset", "mcp_server_name": "tools"}],
)

with open("data.csv", "rb") as f:
    file = client.beta.files.upload(file=f)

session = client.beta.sessions.create(
    agent=agent.id,
    environment_id=environment.id,
    async_tools={"type": "enabled"},
)
```

**Error 1: mismatched names.** `mcp_server_name` refers to a server by the `"name"` given in `mcp_servers`, so it should read `"my-tools"`.

**Error 2: no built-in tools.** Both toolsets belong in one list:

```python
tools=[
    {
        "type": "agent_toolset_20260401",
        "default_config": {"enabled": True, "permission_policy": {"type": "auto"}},
        "configs": [
            {"name": "web_fetch", "enabled": False},
            {"name": "web_search", "enabled": False},
        ],
    },
    {"type": "mcp_toolset", "mcp_server_name": "my-tools"},
]
```

With the `auto` permission policy, a tool call may pause until it is approved. This job is unattended, so its handler should respond `deny`; a blanket `allow` for paused calls is never acceptable.

**Error 3: uploaded but never mounted.** Uploading is half the work. Add `resources=[{"type": "file", "file_id": file.id, "mount_path": "/data.csv"}]` to the session call.

**Not an error: `agent=agent.id`.** The bare ID is valid. The alternative, `agent={"type": "agent", "id": agent.id, "version": agent.version}`, states the version too.

In production, the `agents.create` call belongs in setup code; store the ID and reuse it for each session.